`response_inclusion` set to `"excluded"` on the Claude API's web fetch tool (`web_fetch_20260318` or later) changes what the response contains but leaves token usage unaffected. The blocks it drops are the nested fetch calls and results consumed by a completed code execution call. Claude reads the code's output, not those blocks, so removing them from the response saves no tokens.